The system prompt and the system card are two separate publications about Claude Haiku 5.5. The first is the system prompt that the model uses on claude.ai and the Claude apps, published at https://platform.claude.com/docs/en/release-notes/system-prompts/claude-haiku-5-5. The second, the system card, covers the safety evaluations and deployment decisions for Claude Haiku 5.5 and is available at https://www.anthropic.com/document/claude-haiku-5-5-system-card.